**Doesn't `write:members` cover adding people to groups?**

*It's membership, after all. I assumed my existing Claude Enterprise key could move users between groups and maybe tweak what a role grants.*

Groups have their own scope. An Enterprise Admin API key needs `write:rbac_groups` to create, rename, or delete a group and to add or remove its members; `write:members` applies to the member and invite `POST` and `DELETE` endpoints.

Even with `write:rbac_groups`, two things stay out of reach. Groups provisioned by your identity provider (`source_type: "scim"`) have their name and membership owned there. Custom roles are read-only through the API, for example with `GET /v1/organizations/rbac_roles`, so changing what a role grants happens in claude.ai organization settings.